**Chart in, chart out?**

*If I give Claude Opus 5.5 a screenshot of a graph, can it hand back a redrawn image? Also, how current is its training?*

It can take the screenshot, but the reply will be text. Claude Opus 5.5 accepts text and images as input and returns text, so ask for something written, such as a description of the graph or the values you want pulled from it.

On recency, two dates are given for Claude Opus 5.5, and they coincide. The training data cutoff is June 2026. The reliable knowledge cutoff, meaning the date through which the model's knowledge is most extensive and reliable, is also June 2026.